**Tutorial: helpful failure messages in a Go command-line tool**

Imagine a small terminal program, built on the Claude API Go SDK, that lets the user pass a model ID as a flag. A typo in that flag should produce a clear hint.

**Step 1. Get at the API error.** The call returns a plain `err`. Declare `var apierr *anthropic.Error` and hand its address to `errors.As(err, &apierr)`. Read `apierr.StatusCode` only when the result is true.

**Step 2. Write a message per status.** A 404 indicates a bad model ID or a bad resource, which is the typo case.

**Step 3. Identify the request.** For statuses without a custom message, print `apierr.RequestID`, the ID of the failed request, next to `apierr.StatusCode`.

**Step 4. Cover failures below the API.** The `else` branch receives transport-level errors.

```go
_, err := client.Messages.New(ctx, params)
if err != nil {
    var apierr *anthropic.Error
    if errors.As(err, &apierr) {
        switch apierr.StatusCode {
        case 404:
            fmt.Println("not found: check the model ID")
        case 429:
            fmt.Println("rate limited: wait before trying again")
        default:
            fmt.Println("API error", apierr.StatusCode, apierr.RequestID)
        }
    } else {
        fmt.Println("transport error:", err)
    }
}
```

The 429 hint fits ordinary rate limiting. A 429 that comes from a monthly spend cap is not retryable.

**Variation.** The switch does not have to use numbers. The unwrapped error also offers `apierr.Type()`, which returns the API's name for the error, such as `"not_found_error"` for a 404, and the tool can branch on that name instead.